# Making `REPL` available for Code Mode

Claude Code runs the JavaScript of its experimental Code Mode through a tool called `REPL`, so the options that limit tools are worth reviewing when the feature won't start. `REPL` shouldn't be in your `deny` rules or in `--disallowedTools`, it should be added to `--tools`, and the launch shouldn't include `--restricted`. Make these changes when the line `Code Mode (experimental) isn't available` gives a reason that includes `this launch's tool options`.